A service with many Claude API call sites doesn't have to add a type check at each one. The Anthropic Java SDK accepts a client-level default that applies to all method calls:

```java
AnthropicClient client = AnthropicOkHttpClient.builder()
    .fromEnv()
    .responseValidation(true)
    .build();
```

If only a particular request should have its response checked for well-typed data upfront, the setting goes into `com.anthropic.core.RequestOptions` instead:

```java
Message message = client
    .messages()
    .create(params, RequestOptions.builder()
        .responseValidation(true)
        .build());
```

Both scopes use the same builder method name, `responseValidation(true)`.